# Questions and Answers: Retrieving Zoom Meeting Reports over a Date Range

These answers follow the Usage Reporting & Analytics guide in the Zoom plugin for Claude, kept under `partner-built/zoom-plugin` in the `anthropics/knowledge-work-plugins` repository.

**Which endpoint does the CSV example use to list meetings?**
The example function `exportMeetingsToCSV(fromDate, toDate, outputPath)` sends `GET` requests to `https://api.zoom.us/v2/report/users/me/meetings`. Each request carries an `Authorization` header with a Bearer access token.

**What parameters go with each request?**
There are four. The date range is passed as `from` and `to`, the batch size is `page_size: 300`, and `next_page_token` holds the token for the page being requested.

**How does the example collect results that span several pages?**
It uses a `do...while` loop, so at least one request is always made. The variable `nextPageToken` is `null` at first. After each call, two lines update the state:

```javascript
meetings.push(...response.data.meetings);
nextPageToken = response.data.next_page_token;
```

The condition `while (nextPageToken)` ends the loop once a response comes back without a token.

**How long do meeting reports remain available?**
According to the guide's data retention notes, meeting reports and webinar reports are available for 12 months.

**Do participant reports last as long?**
They do not. The guide states that participant reports are available for 1 month after the meeting ends.

**What about quality data?**
QSS, which the guide expands as Quality of Service, has a stated availability of 30 days.